A chemistry tutoring app has server-side `fallbacks` turned on in the Claude API. After a backup model answers a student, the next short follow-up request gets a 404, even though the conversation was active seconds earlier.

The app uses message threads (Messages API beta, header `message-threads-2026-08-12`), and a thread keeps a single model. A response written by a fallback model is therefore not stored, so there is nothing to continue from. The sign is a `fallback_message` entry in the response's `usage.iterations`.

On seeing that entry, the app should send the whole conversation, including the fallback response and the student's next message, in a new request with `"thread": {"type": "create"}`. That request keeps the server-side fallback beta header along with the threads header. The SDK's thread helper handles this case itself.